An engineer preparing an A/B/C eval of a preserved-thinking migration edits the eval runner's configuration and leaves production code alone. The experiment needs the Claude API to drop invalidated `thinking` blocks instead of returning an error, so that lost reasoning can be recorded and compared with scores. This applies to models that check replayed reasoning against its original conversation, such as Claude Mythos 5.2 or Opus 5.5 and later. The setting placed in the runner, and never in production code for this experiment, is `drop_block`.